A second-year law student in a housing clinic hangs up after a call with a tenant and realizes the only record of it is a sticky note. She wants one dependable place where every contact on the case is written down.

The `/client-comms-log` skill does that job. It belongs to the legal-clinic plugin, called Claude for Law School Clinics, in Anthropic's GitHub repository anthropics/claude-for-legal. The skill logs client communications of every common kind: calls, emails, texts, letters, in-person meetings and voicemails. Each case has its own record. Every entry is dated and states the direction of the contact, the medium, a summary and action items. The record is append-only, meaning new entries are added and earlier ones are left as written, so her call with the tenant becomes a permanent, dated line in that case's history.